A bike-rental company's support agent runs on Managed Agents and uses tools such as a station lookup and a refund calculator. The Go developer behind it was about to wrap every tool function in hand-written timing code to learn which one slows replies down.

If the tools run through the SDK's session tool runner, the component that executes tools for a Managed Agents session, OpenTelemetry tracing in the Anthropic SDK already covers them. The Python, TypeScript, and Go SDKs trace each tool that their session tool runner runs, in addition to the requests the code sends.

The developer updates with `go get github.com/anthropics/anthropic-sdk-go/v2@latest` and registers a tracer provider before the first call. Tool runs then appear as spans, the individual records in a trace. SDK tracing for Managed Agents works with all models on the Claude API, Claude Platform on AWS, and Claude Models on Google Cloud (Anthropic managed).